A security reviewer examines an expense-approval tool server. Midway through a request, it hands its saved progress to the client and reads it back on the next call, using the contents without any check.

That saved progress is `requestState` in Model Context Protocol (MCP) proposal SEP-2322, Multi Round-Trip Requests (created 2026-02-03, status Final). It lets a server continue a tool call across round trips by passing state through the client. The proposal warns of the risk: a malicious or compromised client could modify the value to alter server behavior, bypass authorization checks, or corrupt server logic.

Servers are therefore required to validate `requestState`. The reviewer should flag the tool until it validates the returned state before acting on it. SEP-2322 is kept as a historical record of the accepted design, and the current MCP specification holds the authoritative requirements.